**Pointer actions compared: where each one can be aimed**

The Claude Messages API browser toolset describes a location on a page in two ways. A coordinate target (`BrowserCoordinateTarget`) is a point in viewport pixels, with `x` measured from the left edge and `y` from the top. An element reference points to an element returned by an earlier `read_page` or `find` result. The four actions below differ in what they do and in which kind of location they accept.

| Action | What it does | Where it acts |
|---|---|---|
| `triple_click` | Left-clicks three times, typically selecting a line or paragraph | A viewport coordinate or an element reference |
| `mouse_move` | Moves the pointer with no click | A viewport coordinate |
| `left_mouse_up` | Lets go of the left mouse button | A viewport coordinate |
| `scroll` | Scrolls at a viewport position | A coordinate target only |

Of the four, `triple_click` is the one that can be pointed at an element by reference. The `left_mouse_up` action is the partner of `left_mouse_down`, which presses and holds the left button, and the two are paired to perform a custom drag.

Scrolling needs more input than a location. Its `scroll_direction` field takes one of four values: `"up"`, `"down"`, `"left"` or `"right"`. Its `target` must be a `BrowserCoordinateTarget`. The distance comes from the optional `scroll_amount`, which is measured in notches of the scroll wheel. Values from 1 to 10 are allowed, and the default is 3 notches.